A cost estimate for cached tokens needs the specific model, because no single rate covers all Claude models. Claude Opus 5 bills 10% of base input, or $0.50 against $5 per million tokens. The share drops to 5% for Claude Sonnet 5.5, Claude Sonnet 5.6, Claude Opus 5.5, and Claude Opus 5.6, and to 2.5% for Claude Mythos 5.1, Claude Fable 5.1, Claude Mythos 5.2, and Claude Fable 5.2. This rate is the prompt caching read price.